**Identifying who runs trials in a therapeutic area while designing a protocol**

Teams designing a new study often need to know which researchers and institutions are already active in the field. Someone working on an immunotherapy protocol can ask Claude to "Find principal investigators at academic medical centers conducting immunotherapy trials". That wording specifies the role being sought, the kind of institution and the treatment area. Claude draws the answer from the clinical trial registry run by the National Library of Medicine at the NIH, reached through the ClinicalTrials.gov connector, whose tool for investigator and site lookups is `search_investigators`.